# Design note: a tool-calling agent loop on Claude Haiku 5.5

This note records how our Messages API agent handles thinking blocks (content blocks that carry the model's reasoning) and tools after leaving Claude Haiku 4.5.

**Parsing.** The loop dispatches on each content block's `type`. Position is unreliable because Claude Haiku 5.5 can put thinking blocks first even if the request never mentions `thinking`.

**Tool results.** Each `thinking` block goes back to the API unmodified alongside the tool results. The loop stores blocks whole, including those that look empty.

**Visibility.** Claude Haiku 5.5 defaults to blocks with a blank `thinking` field and just a `signature`. Our debugging view needs readable reasoning, so requests ask for the summarized form that Claude Haiku 4.5 gave.

**Tool choice.** Forcing a call, with `tool_choice` set to `any` or a named tool, makes Claude Haiku 5.5 begin with the call and bypass thinking. Planning steps benefit from reasoning, so they use `auto`, and the prompt states when each tool applies. The relevant fields are:

```json
{
  "model": "claude-haiku-5-5",
  "thinking": { "type": "adaptive", "display": "summarized" },
  "tool_choice": { "type": "auto" }
}
```

**Context growth.** Long sessions consume more input tokens than before, since Claude Haiku 5.5 holds on to thinking blocks from earlier turns where Claude Haiku 4.5 kept the latest turn's alone. Thinking block clearing is our mechanism for removing older blocks.

**Streaming.** The client no longer sends the `fine-grained-tool-streaming-2025-05-14` beta header. Some runs include the computer use toolset, `computer_toolset_20260801`, and that header next to a toolset entry draws a 400 error. Fine-grained streaming is now requested per tool: every user-defined tool that needs it carries `eager_input_streaming: true`.